Claude Managed Agents has the HIPAA status "Not eligible". The status applies to all Managed Agents sub-features, so webhooks, the beta feature that notifies an HTTPS endpoint of major state changes, are not eligible for HIPAA either. The endpoints to which this data-handling status applies are `/v1/agents`, `/v1/sessions` and `/v1/environments`.